# Switching accounts in the app that hosts a Remote Control session

A Remote Control session that ended because its host app changed accounts can't be carried over to the new account; a new Remote Control session has to be started under that account. This applies when the Claude desktop app or an IDE hosts the Claude Code session and supplies its login token. Once the app tells Claude Code that it uses another Claude account, Claude Code sends it this line:

```text
Remote Control stopped — the app running this session is now signed in to a different Claude account
```